**Q: What was the Arborgold project, and what did Caylent Accelerate find when it first looked at their database?**

Arborgold is a software company, and its migration was the flagship engagement for Caylent Accelerate, Caylent's Claude-based agentic delivery system, as well as one of its earliest. Arborgold had carried its SQL Server estate for more than a decade: 2,500 stored procedures across five database clusters. The target was Amazon Aurora PostgreSQL.

Accelerate began by reading the whole estate and found that 1,850 of the 2,500 procedures were dead code that no workload had touched in years. According to Anthropic's case study, a manual team would have translated those objects anyway. Claude classified every object and retired the dead ones.